Deleting a Compliance Access Key or a Console Admin API key, the two key types for the Claude Compliance API, takes effect on the next request. There is no grace period in which the deleted key keeps working. Compliance Access Keys, which primary owners and organization owners create in claude.ai, also do not expire on their own, so the passage of time does not retire one.